A company sells a sales-call coaching tool, and its customers run it on different clouds. The team wants long sessions summarized with the latest exchanges left verbatim, and needs to know where that can run.

The feature is keep-tail compaction, which summarizes older turns and sends recent turns after the summary word for word. It is available in beta, on select models, on six platforms:

- Claude API
- Amazon Bedrock
- Amazon Bedrock (`bedrock-runtime`)
- Claude Platform on AWS
- Claude Models on Google Cloud (Google managed)
- Microsoft Foundry

The beta is named `compact-2026-09-04`. On `bedrock-runtime`, the feature is available through the InvokeModel API, and the beta is sent in the request body. Model lists vary by platform: Claude Opus 5.6 is supported on the Claude API and `bedrock-runtime`, but it is absent from the Amazon Bedrock list.